**One borrowed key, three symptoms?** A partner gave us their Claude API key, and our code uses it inside a `limited` cloud sandbox on Claude Managed Agents (beta). Vault calls, memory calls and file transfers all fail differently. Three bugs?

**Answer:** They can share a cause: another organization owns the key. How that shows up depends on the call. Vault and vault credential requests get a 403 starting `The organization that sent this request is not allowed from this sandbox.` Memory store, memory and memory version requests get a 403 starting `This credential's organization is not allowed from this sandbox or network.` File uploads and downloads get a 404 whose message names no cause, so it resembles a missing file. Confirm which organization owns the key, and if it is another one, move these calls out of the sandbox.